The Meeting Request Extractor is an example listener in the email agent demo of the anthropics/claude-agent-sdk-demos repository. A listener is a TypeScript file that exports a `config` object and an async `handler` function. This example is placed at `agent/custom_scripts/listeners/meeting-extractor.ts`, and because it is enabled and subscribes to `email_received`, its handler runs on each incoming email.

```typescript
export const config: ListenerConfig = {
  id: "meeting_extractor",
  name: "Meeting Request Extractor",
  description: "Extracts meeting details from emails and creates calendar events",
  enabled: true,
  event: "email_received"
};
```